**Q: If I guess wrong on prompt cache duration for Claude Sonnet 5, which mistake costs more?**

Choosing 5 minutes when pauses are common cost more in Anthropic's August 23, 2026, measurement of a 20-issue triage job, with cache reads at $0.20 USD per million tokens. Cost per session:

| Turns paused | 5-minute cache | 1-hour cache |
| --- | --- | --- |
| None | $0.60 | $0.70 |
| 5% | $0.69 | $0.70 |
| 10% | $0.99 | $0.71 |

The 1-hour setting lost $0.10 USD with no pauses, while the 5-minute setting lost $0.28 USD at 10%. Read the 5% row with care: the settings came out nearly tied because that random draw's pauses fell on small prefixes.